**Attaching an MCP resource in Claude Code**

*Q: Claude Code, MCP server with documents on it. How do I get one into my message?*

Type @ and pick it from the menu. This works for anything the MCP server offers as a resource, which is MCP's term for data such as a document. Claude Code adds the resource's contents to your message, so Claude receives the data together with what you wrote. For example, you could attach a workshop agenda resource and write "Book a room for each session," and Claude would read the session times from it. An attached resource shows the data as it was when the message was sent.